In Claude Managed Agents (beta), the term *outcome* names a mode in which a session performs work toward a stated finish line. The developer writes a rubric that describes what "done" looks like, and the harness then cycles through iterating, grading and revising the artifact. The cycle stops when the artifact meets the rubric, when the iteration cap `max_iterations` is reached, or when the run is interrupted.